# Worked example: ordering a worklist with single-agent-loop-kit

The audit step (Step 0) of Anthropic's single-agent-loop-kit skill has Claude put a Worklist of checkboxes in `single-loop/PLAN.md`. This example uses a hypothetical system with a router and five subagents, A to E.

| Agent | Verdict | Traffic |
| --- | --- | --- |
| A and B | merge (combine the two) | moderate |
| C | `fold` (becomes a skill, tools, or both) | highest |
| D | `fold` | low |
| E | `as-tool` (keeps its context, called like a tool) | high |

The kit orders the groups as merges, then folds, then as-tool changes, and traffic only sorts items inside a group. The A and B merge therefore leads even though C is busier. C precedes D among the folds because it carries more traffic. E comes last despite its high traffic.

Without traffic data, C and D would be sorted lowest risk first. The one with the fewest tools that change something and the best eval coverage would go ahead.

Folding C is the first fold, so the same change converts the router into the main agent, which may from then on answer and call tools itself. If C's prompt carries persona or tone instructions, the audit records them in the plan's "Prompt notes", because voice is owned by the main prompt in the single loop.

At the check-in that closes the audit, Claude presents the order in which it would work the plan under Recommend, with its reasons. Under Need it asks the person "Are these verdicts right?"